"Can't check out" is the kind of phrase Claude should lead with when describing who an incident affects: the experience people are having comes first, and the share affected comes second. The scale of breadth runs from everyone, through a region or cohort, one customer and internal only, down to nobody yet. Both the wording order and the five categories are set out in the severity guidance of the `incident-investigate` skill, part of the claude-tag-oncall plugin.